**Q: What can I do to manage message batches from the beta client in the Anthropic Rust SDK? I need to start them, check on them, and sometimes call them off or remove them.**

All of that lives under `client.beta().messages().batches()`:

| Method | Endpoint | Returns |
| --- | --- | --- |
| `create(BatchCreateParams)` | `POST /v1/messages/batches` | `BetaMessageBatch` |
| `retrieve(BatchRetrieveParams)` | `GET /v1/messages/batches/{message_batch_id}` | `BetaMessageBatch` |
| `cancel(BatchCancelParams)` | `POST /v1/messages/batches/{message_batch_id}/cancel` | `BetaMessageBatch` |
| `list(BatchListParams)` | `GET /v1/messages/batches` | `Page<BetaMessageBatch>` |
| `delete(BatchDeleteParams)` | `DELETE /v1/messages/batches/{message_batch_id}` | `BetaDeletedMessageBatch` |

Creating, retrieving and canceling each return the batch itself. Listing returns a page of batches. Canceling and deleting are separate operations: `cancel` is a `POST` that returns a `BetaMessageBatch`, while `delete` is a `DELETE` with its own return type, `BetaDeletedMessageBatch`.